**Finding the cause of a failed EFS deploy without exposing a token**

Your AWS session token can appear in debug output, so leave `--debug` off every command when investigating a failed CloudFormation deploy. Unexplained failures go to your Anthropic account team with the complete output. This advice covers Amazon S3 customer-owned storage in the Enterprise Frontier Safeguards (EFS) beta. For any failure besides an `Fn::Select` error, first look for the reason yourself in one of two places: the stack's **Events** tab, or the pair of read-only commands listed under the deploy command in the Claude Console's **Create in AWS** step.